# Glossary: terms for deriving Claude structured outputs schemas from Java classes

These entries apply to the Claude Java SDK, which builds a JSON schema from a class passed to `outputConfig(Class<T>)` so that the reply can be deserialized into that class. The examples use this pair of classes:

```java
static class Vehicle {
    public String plate;
}

static class Truck extends Vehicle {
    private int axleCount;

    public int getAxleCount() { return axleCount; }
}
```

**Default inclusion.** Visibility decides what enters the schema. Fields and getter methods marked `public` are included, and members with any other visibility are skipped.

**Override annotations.** Jackson's `@JsonIgnore` takes a `public` field or getter out of the schema. Jackson's `@JsonProperty` brings a non-`public` one in.

**Getter-derived name.** For a `private` field exposed by a `public` getter, the property name comes from the method. In `Truck`, `getAxleCount()` yields `"axleCount"`, just as `getMyValue()` yields `"myValue"`. A getter with an unconventional name needs `@JsonProperty` on the method.

**Inheritance.** A subclass and its base class contribute to a single flat object. `Truck` therefore produces `plate` and `axleCount` at the same level.

**Composition.** A class that holds fields of other class types produces nested objects. A class with the field `public Vehicle vehicle;` yields a `vehicle` key whose value is an object containing `plate`.

**Propertyless class.** Every class must supply one property or more, and the SDK raises a validation error otherwise. Causes include a class with neither fields nor getters, `@JsonIgnore` on every `public` member, and the absence of `@JsonProperty` on every non-`public` member.